**Q: If my first per-message effort change on the Claude API brings in a beta header I wasn't sending before, do I lose what's cached?**

Anthropic's October 21, 2026 test says no. A request that sent a beta header for the first time mid-conversation read everything the previous request had stored in the prompt cache, in all 54 trials. The trials covered 5,000-token conversations on Claude Fable 5.1, Claude Opus 5.5, Claude Sonnet 5.5, and Claude Haiku 5.5, plus 100,000-token conversations on all of those except Claude Fable 5.1, always with one-word replies. A system message sent with no beta header also read the full cache, in all 15 trials.